**When I throw a plain `Error` to halt my Claude tool loop, my own retry logic catches it and sends the turn again. What's the clean fix?**

Give intentional stops their own type. A retry wrapper around the streaming TypeScript tool runner (`client.beta.messages.toolRunner`) re-issues non-API failures such as dropped connections, so a generic `Error` looks retryable. Declare a small class, throw it for a cut-off tool input and for `schema_enforcement_failed`, and let the `catch` pass it along:

```typescript
class TruncatedToolInput extends Error {}

// after finalMessage(), on a tool call cut short:
throw new TruncatedToolInput(`tool input cut off by ${message.stop_reason}`);
// on schema_enforcement_failed:
throw new TruncatedToolInput("output never matched the schema");

// in the catch block:
if (err instanceof Anthropic.APIError || err instanceof TruncatedToolInput || attempt >= 2) {
  throw err;
}
```

Only errors that fall through that condition lead to a new runner.